After a coffee break, a developer testing a newsletter-drafting agent checks Docker and finds no container for her agent. She suspects a crash. Her setup is self-hosted Claude Managed Agents on the Docker Compose stack, where sessions run their tools in sandbox containers.

An empty list can be normal here. A sandbox container exits about a minute after a turn ends, and the session's next message starts a new container.

To see one, she leaves the `ant beta:sessions connect` chat open and asks the agent again:

```text
Run `hostname` with the bash tool and tell me the output.
```

While it replies, she lists the containers from her other terminal:

```bash
docker ps --filter label=cma-server.sandbox
```

The list then shows the container whose `cma-sandbox-` name the agent reports.